**`dependencies` in a Claude Code marketplace plugin entry**

`dependencies` is an array in a plugin entry of a Claude Code `marketplace.json`. It lists the plugins that must be enabled for this plugin to work. Each item takes one of three forms: a plugin name as `"name"`, a plugin name with its marketplace as `"name@marketplace"`, or an object. The fragment below uses the two string forms.

```json
"name": "my-plugin",
"dependencies": ["formatter", "linter@my-marketplace"]
```